Which models handled this request, did the credit apply, and what was sent on each attempt? Those questions come up when a refused Claude request has gone through the beta client-side fallback middleware, which retries it on a developer's list of models. The first is answered by the response's `fallback` blocks along with its `model` field. For the second, inspect `usage.fallback_credit`, using a non-streaming response. The third calls for another SDK middleware, registered after the fallback one, since every request passes in front of it.